**Q: Must I choose between live output and a complete response object? Our Java code downstream expects the same kind of `Message` that the non-streaming Claude call returns.**

You can have both. The Anthropic Java SDK includes `com.anthropic.helpers.MessageAccumulator`, which records events while you process them and assembles a `Message` similar to the non-streaming API's result. Create one, feed it every event, and read the message after the stream ends. Here `client` is a synchronous `AnthropicClient` and `createParams` is a `MessageCreateParams`:

```java
MessageAccumulator messageAccumulator = MessageAccumulator.create();

try (StreamResponse<RawMessageStreamEvent> streamResponse =
         client.messages().createStreaming(createParams)) {
    streamResponse.stream()
        .peek(messageAccumulator::accumulate)
        .forEach(event -> IO.println(event));
}

Message message = messageAccumulator.message();
```

If you need a `BetaMessage` instead, `BetaMessageAccumulator` is used in the same manner.